**Zoom's 32kHz raw audio on the command line**

Zoom uses a 32kHz sample rate, which ffmpeg and ffplay are told through `-ar 32000`. The sample encoding, signed 16-bit little-endian PCM, is declared with `-f s16le`, and the channel count with `-ac 1` for mono or `-ac 2` for stereo. Playing a mono file looks like this:

```cmd
ffplay -f s16le -ar 32000 -ac 1 audio.pcm
```

The sample rate and the flag meanings are as stated by zoom-meeting-sdk-windows, the skill on the Zoom Meeting SDK for Windows in the partner-built Zoom plugin of anthropics/knowledge-work-plugins.